Last spring, Darnell paid for Claude for a short stretch while preparing lesson plans for his high school chemistry classes, then cancelled over the summer. Now a new term is starting, he sees a discount advertised, and he tries to claim it. He is puzzled by the result: "This promotion is not available for your account." He pays nothing at the moment, so why is he blocked?

The earlier subscription is the cause. This Claude error appears not only for active paid subscribers but also for anyone who has been a paid subscriber in the past, even when no subscription is running today. Coupons and promotions are generally only available to users trying out a paid Claude plan for the first time, and Darnell's first time was last spring. Having cancelled since then does not remove him from the group of past paid subscribers.